**Giving a Claude Desktop session a different name**

When several Claude Code conversations, called sessions, run in parallel in the Claude Desktop Code tab, you may want to change what one of them is called. First open the one to be renamed. Then look at the title bar and click the session title displayed there.